A count of cache reads greater than zero in an application's logs is evidence that cached prompt content is being read on Claude API calls. A team that has crossed caching off its list without seeing such evidence may be hunting for new latency gains while an existing measure does nothing. Looking at code or logs to establish that a current optimization functions comes ahead of moving past it. For prompt caching, that cache-read figure is the check `/claude-api latency-optimize` uses.